**Pre-merge checklist for a cached system prompt (Claude API, TypeScript)**

Run through these checks before shipping a change to a request that uses prompt caching. The reference request caches a system prompt for one hour on Claude Opus 5.6:

```typescript
const response = await client.messages.create({
  model: "claude-opus-5-6",
  max_tokens: 16000,
  system: [
    {
      type: "text",
      text: "You are an expert on this large document...",
      cache_control: { type: "ephemeral", ttl: "1h" },
    },
  ],
  messages: [{ role: "user", content: "Summarize the key points" }],
});
```

- [ ] **The lifetime is the intended one.** `ttl: "1h"` sets a time-to-live of 1 hour. If a refactor drops the field and leaves `{ type: "ephemeral" }`, the block falls back to the 5-minute default.
- [ ] **The prefix is byte-identical between calls.** Caching matches on the prefix, so one altered byte, at any position in it, invalidates whatever comes later. An edit does not have to be large to do this.
- [ ] **The system prompt is frozen.** Look for `Date.now()` or a UUID interpolated into the text.
- [ ] **Tools appear in a deterministic order.** Check as well that the tool set does not vary and that key ordering is stable.
- [ ] **Volatile content has a chosen place.** Since a change invalidates what follows it, the position of anything that differs per request is a design decision.
- [ ] **Cache reads are observed.** Log `response.usage.cache_read_input_tokens` over repeated requests with the same prefix. A steady zero means a silent invalidator, a change that breaks the cache without notice, is at work.